# Decision Guide: Write a Claude API Tool Schema by Hand or Generate It?

A function offered to Claude as a tool needs a JSON schema describing its arguments. There are two ways to get one.

## Writing it yourself

This route suits someone who already knows JSON Schema. The specification is a general one for data validation, has been around for years, and is not tied to AI or tool calling. AI developers adopted it as a handy means of describing function parameters and validating data, so earlier experience with it is relevant. For a small Python function such as `get_current_datetime(date_format="%Y-%m-%d %H:%M:%S")`, there is only one property to describe, a string named `date_format`.

## Letting Claude generate it

This is the easy route when you would rather not start from a blank file. It needs three inputs in a conversation with Claude:

1. The code of the tool function, copied from your project.
2. Anthropic's tool use documentation, included as context.
3. A request such as: "Write a valid JSON schema spec for the purposes of tool calling for this function. Follow the best practices listed in the attached documentation."

The request refers to attached documentation, so the second input has to be present for the wording to make sense. When Claude has produced the schema, copy it into your code file.

## Choosing

| Situation | Route |
|---|---|
| You know JSON Schema and the function has few arguments | Either one |
| You want a properly formatted schema that follows the documented best practices without drafting it | Generate it with Claude |
| You have the function's code but little JSON Schema experience | Generate it with Claude |